A technical trainer notices that half his workshop audience falls behind while the other half waits, and most people only watch the screen without trying anything themselves.

Blank Metal, an AI-native engineering firm, built an internal tool for its own sessions that deals with this. Lectern is a real-time live training companion used to run Claude Code and Claude Cowork training. As Chief Revenue Officer Elli Rader described it to Anthropic, the presenter controls a shared session, and participants can either follow along in real time or navigate the material at their own pace.

Most people run Lectern side by side with their terminal so they can implement immediately rather than just watch a demo. "You're not just learning about Claude, you're building with it at the same time," Rader said. She called Lectern a big part of how the firm scaled its training to more than 700 people.